`tunnel.id` is the Helm value to edit when a Claude Enterprise MCP tunnel install stored the wrong tunnel ID, and `tunnel.domain` is its counterpart for the domain. Change whichever is wrong and hold off on deploying. Helm commands in the correction use `values.yaml` and the name `mcp-tunnel` unless a step says otherwise; an install with another install name substitutes it in every step and command. Research preview tunnels need release 3.0.0 or later for these steps.